**No errors logged, yet the assistant forgets**

The monitoring dashboard for a farm-management chat assistant is green, but growers say it loses track of planting decisions late in the season. The app runs on Claude Opus 5.6 and lets Claude Platform condense the conversation once it passes a set number of tokens. That is compaction at a token threshold, and compaction is in beta.

The likely culprit is `max_tokens`, the response limit. With threshold compaction, a limit that is too low can leave the summary cut off or absent, and the API returns no error to alert anyone. The fix applies to every request that turns compaction on:

```json
"max_tokens": 16000
```

Treat 16,000 as the floor. If the assistant runs at `xhigh` or `max` effort, use at least 64,000 and stream the response.